**What an archived agent memory store still allows**

Rejected memory writes and an inability to attach to new sessions are the two restrictions on an agent memory store that has been archived. Archiving does not block removal of content, because deletion and redaction are still permitted for privacy scrubbing. The archiving event itself can be found in Anthropic's Compliance API activity feed, where its type is `platform_memory_store_archived`.

```
GET /v1/compliance/activities?activity_types[]=platform_memory_store_archived
```